Commands shown at the Create in AWS step of the **Connect storage** dialog box come with two identifiers filled in: the platform's organization ID and the customer's user profile ID. The step is part of setting up a customer-held Amazon S3 bucket for Enterprise Frontier Safeguards (EFS). It also supplies the only setup file that the customer should run, as opposed to the review-only copies in Anthropic's documentation.